**File and search tools as seen by a Claude Code PreToolUse hook**

A PreToolUse hook in Claude Code runs on a tool call and receives JSON that includes `tool_name` and `tool_input`. The shape of `tool_input` depends on the tool. Five tools handle files, and they divide into those that name one file and those that search across many.

`Write`, `Edit`, and `Read` each name a single file through `file_path`, which is an absolute path. `Write` creates or overwrites a file, and its only other field is `content`, the text to be written. `Edit` replaces a string inside a file that already exists: `old_string` holds the text to find, `new_string` holds its replacement, and the boolean `replace_all` says whether every occurrence changes. `Read` returns file contents and can be narrowed by two optional numbers, `offset` for the line number where reading begins and `limit` for how many lines to read.

`Glob` and `Grep` have no `file_path`. Both take a `pattern`, but the word means something different in each. For `Glob`, which finds files by name, it is a glob such as `"**/*.ts"`, and the optional `path` is a directory that defaults to the current working directory. For `Grep`, which searches file contents, it is a regular expression such as `"TODO.*fix"`, and the optional `path` can be a file or a directory.

`Grep` carries four more fields. The optional `glob` filters which files are searched, the boolean `-i` makes the search case insensitive, and the boolean `multiline` enables multiline matching. `output_mode` takes `"content"`, `"files_with_matches"`, or `"count"`, and it defaults to `"files_with_matches"`.